`com.anthropic` artifacts, which make up the Claude API Java SDK, all move to the Apache License, Version 2.0 with the release that first uses API version `2026-10-21`. The change leaves none of them out. Earlier versions, such as v2, remain under the MIT License. Java code needs no edits for the new license, but dependency license records should be updated.